`whiteboard:read` and `whiteboard:read:admin` are Zoom classic OAuth scopes for reading whiteboards. The first is described as "Get my whiteboard(s)" and the second as "Get account’s whiteboard(s)". Both are associated with the same two APIs, List all whiteboards and Get a whiteboard. The entries open the Whiteboard group of the classic scopes reference in the partner-built Zoom plugin, part of Anthropic's knowledge-work-plugins repository.